Walter has fifteen years of manuscripts and notes on his computer, and the idea of letting an AI rearrange his entire desktop makes him nervous. He would like to watch it handle something smaller first.

Claude Desktop allows that. When he starts a new task and the access prompt appears, Walter can give Claude just his Downloads folder or just his Documents folder in place of the full desktop. Claude reaches only the folders he has connected, with the permissions he has set, so the trial stays within that one area. He can then look over the folder structure and the summary Claude produces. Once he has seen how it works, he can expand access to cover more of his files.